**Effort sits one level down in a C# request to Claude**

Placing an effort value beside `Model` and `MaxTokens` is the wrong location in the Claude API C# SDK, because effort is not a top-level request property. It is nested in an object of its own. The value itself is simple to write, as the enum converts implicitly to `ApiEnum<string, Effort>` and can be assigned directly. The object that holds it, and the request property that takes the object, are both called `OutputConfig`.

```csharp
OutputConfig = new OutputConfig { Effort = Effort.High },
```